Viktor has an unusual network arrangement on his development machine, and Claude Code in his terminal doesn't reach the extension running in his editor. He knows the address where the editor can be reached and wants to supply it himself.

Normally no setting is needed. Claude Code auto-detects the correct address for connecting to the IDE extension, and that detection covers WSL-to-Windows routing, where Claude Code runs in WSL and the editor runs on Windows. To replace the detected address, Viktor sets `CLAUDE_CODE_IDE_HOST_OVERRIDE` to the host address Claude Code should use:

```bash
export CLAUDE_CODE_IDE_HOST_OVERRIDE="192.168.1.50"
claude
```

He can confirm the value with `echo $CLAUDE_CODE_IDE_HOST_OVERRIDE` in the same shell, since the assignment prints nothing on success.